**Can I upgrade `axt-verify` a few weeks early so it's ready when Anthropic swaps out the transparency log's ECDSA key?**

The release you need isn't out before then. When a new key replaces the ECDSA key on the Access Transparency log (beta), Anthropic publishes the `axt-verify` release carrying that key on the switch date, the same day the key starts signing. Schedule the upgrade for that day.

Every `axt-verify` release ships with its keys built in and never reads a key from the API, so an older release cannot pick up the new key by itself. A release without the key in use fails with exit status `1`, and the failure clears once you run the matching release. The February 5, 2027, ML-DSA-65 addition is not a replacement and needs no action.